The `ro` (read-only) value of `mode` in Claude Desktop on 3P's `allowedWorkspaceFolders` key has two further limits. In Code, a device or SSH host that has Claude Code managed settings applies it to file tools only, unless those settings set `parentSettingsBehavior` to `merge`. And when the read-only folder holds Claude's own data, as the home folder does, the restriction is enforced in tasks only.